A message bus, the publish-and-subscribe pattern for coordinating agents, still has a router, according to Anthropic's April 10, 2026 post on multi-agent coordination patterns. That router is a central component that decides where events go. Shared state, where agents read and write a common store directly, is decentralized by contrast. From this difference the post concludes that if eliminating single points of failure is a priority, shared state provides that more completely than a message bus does.